An agent that has to run bash commands, work with files or search the web can get those abilities from prebuilt tools in Claude Managed Agents, which is in beta. One entry in the agent's `tools` list switches on the set, which covers those three kinds of work and more. That entry is `{"type": "agent_toolset_20260401"}`, and in the Python SDK it is passed to `client.beta.agents.create`.